**The policy warning in Claude Desktop's `main.log`**

`main.log`, kept in the Claude Desktop logs directory, receives a warning when Claude Code managed settings on the device replace the organization's Claude Desktop policy and a limit from that policy is missing. Claude Desktop writes the same warning to its diagnostic report. The warning states three things: the session types that are affected, the limits that are missing, and the fix. The check that produces it requires Claude Desktop 5.1231.0 or later.